Conversation history surviving a process restart was the subject of a fix in Claude Code v2.1.207. The case was narrow: a session running in the background had moved into a worktree, and the user then restarted its process from the `claude agents` screen. After the fix, the conversation was retained. That screen is agent view, the research-preview interface for managing background sessions.